`/infringement-triage`, in the ip-legal plugin of Anthropic's claude-for-legal repository, tells Claude to end with the next-steps decision tree defined in the `## Outputs` section of the plugin's CLAUDE.md. Claude customizes the options to what the triage just produced. The five default branches are draft the X, escalate, get more facts, watch and wait, and something else; the skill calls them "a starting point, not a lock-in." The lawyer picks the branch.